**Browser use tool isolation extends to neighboring tools**

The browser use tool (`browser_toolset_20260801`) calls for a dedicated container or virtual machine that holds both the browser and the executor running Claude's calls. Give it minimal privileges and cut it off from sensitive filesystems and internal networks. Any other tool you run alongside needs identical isolation. Start the browser on a fresh profile containing no credentials. For a task that cannot avoid a logged-in session, sign in with a dedicated low-privilege account and continue to require human confirmation for actions that change the account.